**Q: Can editing prompts really move the Claude API bill, or is that just tinkering?**

Two prompt-level changes produced measured savings in Anthropic's tests, and neither hurt quality.

The first is a prompt audit, which means reviewing your prompts against the Claude model you run now. It saved 14% on both model upgrades tested. Quality held on both and improved on one, and runs finished faster because they took fewer tool rounds.

The second is asking for shorter answers. Output tokens dropped 39%, which brought the cost down about 13%, with faster responses and no quality loss.

In Anthropic's recommended order, the audit comes just before upgrading the model, while shorter answers come later, after lowering effort and re-running failures.